A translation agency's agent edits documents in a word processor. The developer routed all keyboard calls through one function, and now the characters "ctrl+s" appear at the end of a paragraph while the file stays unsaved.

Claude's computer use toolset, `computer_toolset_20260801`, has two member tools that both take `text` but treat it differently. `type` enters the string literally at the current keyboard focus. `key` presses a key or a `+`-joined combination, such as `"Return"`, `"ctrl+s"`, or `"alt+Tab"`. It also accepts an optional `repeat` from 1 to 100, with a default of 1.

```json
{
  "type": "tool_use",
  "id": "toolu_01Sb4g7TkY9wLu3pX6zM8eQc",
  "name": "key",
  "toolset_name": "computer",
  "input": { "text": "ctrl+s" }
}
```

The application needs separate handlers: one that types characters, and one that presses the combination `repeat` times.